**Should settings like headers go on the client or on each call? I'm writing my first Go program against the Claude API and both seem to compile.**

Both places are valid, and the difference is scope. The Anthropic Go SDK follows the functional options pattern. Each function in the `option` package (`github.com/anthropics/anthropic-sdk-go/v2/option`) returns a `RequestOption`, which is a closure that mutates a `RequestConfig`. An option handed to `anthropic.NewClient()` applies to every request that client makes, while an option added to a call such as `client.Messages.New()` applies to that one request.

```go
client := anthropic.NewClient(
	option.WithAPIKey("my-anthropic-api-key"), // client-wide
)
message, err := client.Messages.New(
	context.TODO(),
	anthropic.MessageNewParams{
		MaxTokens: 1024,
		Messages: []anthropic.MessageParam{
			anthropic.NewUserMessage(anthropic.NewTextBlock("Name three rivers.")),
		},
		Model: anthropic.ModelClaudeOpus5_6,
	},
	option.WithRequestTimeout(20*time.Second), // this call only
)
```